A scheduled deployment is a Claude Managed Agents feature that runs an agent on a cron schedule. Every time the schedule fires, the agent opens a new session and carries out its task. Developers do not need to build or host a scheduler themselves. Anthropic released the feature in public beta on the Claude Platform.